**Decision guide: should a Python call to the Claude API stream?**

For most requests made with the Claude API Python SDK, the answer is yes. Streaming means the response arrives in pieces as it is generated, and it is the recommended default even for programs that never show text live.

*You only want the finished answer.* Stream anyway. Open the request with `client.messages.stream()` and call `.get_final_message()`. You receive the complete response, you gain timeout protection, and you write no per-event logic.

```python
with client.messages.stream(
    model="claude-opus-5-6",
    max_tokens=64000,
    messages=[{"role": "user", "content": "Draft a product changelog"}]
) as stream:
    final_message = stream.get_final_message()
    print(final_message.usage.output_tokens)
```

*You want to display text as it arrives and also keep the result.* Loop over `stream.text_stream` first, then call `stream.get_final_message()` while still inside the `with` block. Do not build your own string or token tally from events along the way, because the helper assembles the text, tool inputs and usage for you.

*You need only raw events and want lower memory use.* Pass `stream=True` to `client.messages.create()`. This form does no final-message accumulation.

*You want a plain non-streaming call with a large `max_tokens`.* Expect resistance. The SDK estimates how long the request will take, and if the estimate exceeds about 10 minutes it raises `ValueError` rather than sending a request whose idle connection could drop. Either streaming form above avoids this guard. Explicitly overriding `timeout` also suppresses it.